A platform engineer has asked her organization's Owner to change where the research team's API requests go. The Owner makes the change in the team's Claude Code configuration on claude.ai, and the engineer assumes that the team's batch scripts and internal chatbot, which also call the API, will follow.

Those tools are unaffected. The change was made in a group configuration, the part of Claude Code server-managed settings that gives one group of members its own settings at **Organization settings > Claude Code > Managed settings**. When a group's configuration sets where API requests go, that applies only to Claude Code. Other tools that call the API, such as the scripts and the chatbot, aren't covered by it.

Group configurations require an Enterprise plan and aren't available yet for organizations with HIPAA enabled.